**Q: If Claude already knows the text editor tool's schema, can I leave it out of my API request entirely?**

You can't omit it completely. Your requests still need a small schema stub, a short object with just a `type` and a `name`. Claude sees the stub and automatically expands it into the full text editor tool specification behind the scenes, so you never write out the complete schema.

The values depend on the Claude model. For example, the Claude Academy course "Building with the Claude API" uses this stub for models whose names do not start with `claude-3`:

```python
{
    "type": "text_editor_20250728",
    "name": "str_replace_based_edit_tool",
}
```

You also supply the functions that perform the file operations that Claude requests.